"Where are the details?" asks a developer at a veterinary scheduling startup. She expected each notification about her appointment agent to hold the whole record, yet the body has little more than a label and an identifier.

That is how webhooks in Claude Managed Agents (beta, header `managed-agents-2026-04-01`) are designed. A delivery carries the event `type` and `id`, never the full object. Her handler should read those values and then fetch the object itself with a `GET` call. The design keeps every delivery small, and a retried delivery cannot hand her stale data, because she always fetches the object directly.

One branch must skip the fetch. For deletion events such as `session.deleted`, `agent.deleted` or `deployment.deleted`, the object no longer exists, so there is nothing to request. The handler treats the event itself as final and updates her own records from it.